# Worked example: "remind me in a week" with the Claude API

This example follows one request through the reminder project in Claude Academy's "Building with the Claude API" course. The project equips Claude with custom tools, which are capabilities built by the developer that Claude can call. The limitations mentioned here are the ones that the course states for Claude generally, with no model version specified.

**The request.** A user writes, "remind me in a week." Fulfilling it requires a starting point, a calculation and an action.

**The starting point.** A week has to be counted from now. Claude might know the current date, but it may lack the exact time, so the "get the current date time" tool supplies both precisely.

**The calculation.** The "add duration to date time" tool adds one week to that starting point, which yields the exact moment for the reminder.

**The action.** Knowing the moment is not enough, because Claude has no built-in mechanism for reminders in this project. The developer's "set a reminder" tool is what actually places the reminder in the system.

**The result.** Claude handles the natural language request by combining the three tools, which lets it calculate the exact time and then set the reminder. No single tool does the whole job.

The same set of tools serves the exchange that the course sets as the project's goal. There the user says, "Set a reminder for my doctor's appointment. It's a week from Thursday," and Claude replies, "OK, I will remind you."